**Can Claude in Chrome attach a photo to a web form for me, or can it only look at images I send it?**

It can put the image on the website for you. With image uploads in the Claude in Chrome extension, you give Claude an image and tell it where to upload it, whether the destination is an expense report, a form attachment, or a picture upload. You might hand Claude a photo of a receipt and direct it to the expense report you are filling out.

This differs from visual context sharing, where you upload an image or capture a screenshot to show Claude which button, field, or detail you mean. Claude in Chrome is available on Pro, Max, Ultra, Team, and Enterprise plans.